`bedrock` and `aws` are distinct Cargo features (optional crate parts) of the Anthropic Rust SDK, which is in beta. The first covers both Amazon Bedrock clients: `bedrock-mantle` through the module `bedrock_mantle`, and `bedrock-runtime` through the module `bedrock`. The second supplies the client for Claude Platform on AWS, in the module `aws`. All three modules are imported from `anthropic::platforms`.

```bash
# Amazon Bedrock
cargo add anthropic --features bedrock
# Claude Platform on AWS
cargo add anthropic --features aws
```